After attaching a customer-managed key to the workspace behind its screenplay-feedback tool, a small studio assumed that every one of its Claude Platform workspaces now logged views by Anthropic staff. A developer added a single green check mark for the whole account to the team wiki.

That check mark overstates the coverage. The log is Access Transparency, which reports each view as an `anthropic_access` event. Enterprise Frontier Safeguards and Enterprise Data Controls (in beta on Claude Platform) switch it on one workspace at a time, so only the workspace that received the key qualified.

The studio's remaining workspaces get no records unless Access Transparency is on for the entire organization. Without that, silence from those workspaces in the Compliance API Activity Feed reveals nothing about access, and the wiki should track the status of each workspace on its own line.